# Two MiB of headroom isn't enough

At an observatory, a developer sets the body limit of an upload-screening service to 32 MiB, reasoning that files sent to Claude stop at 30 MiB. A 27 MiB instrument manual is rejected anyway.

The service is an AI security server for Inference hooks (Claude Enterprise only), receiving file frames from file checks (beta). When **Send file content** is on, the file travels as base64 in `content.data`, and the frame is about a third larger than the file. The manual therefore arrives at roughly 36 MiB. At the default size limit of 30 MiB, a frame can reach about 40 MiB. Frames without content are small, which is why nothing failed before the setting was enabled.

Many servers default to far lower limits. The developer should accept bodies up to 64 MiB, the ceiling for any frame, or have an Owner lower **Largest file size (MB)**.